**Whose record identifies the paying customer?**

An analytics product may send Claude API requests for hundreds of business customers from one back end. When one of those requests should be charged to a customer under Linked billing (beta), it has to say which customer. It does so by carrying an ID, for example `uprof_01HV9Z`. That ID belongs to a record stored in the developer's Claude organization that represents the customer. The record is called a user profile, and its ID on the request is what tells Anthropic who gets the bill.